"Failed to join session" is one of the common issues covered by the Zoom Video SDK Linux session-join example in the partner-built Zoom plugin of Anthropic's knowledge-work-plugins repository. The example gives four causes. The JWT token may be invalid, the session name may not match the token's `tpc` claim, the SDK credentials may be wrong, or the token may have expired. The `tpc` claim is the JWT payload field that holds the session name. The stated solution is to verify the JWT payload and regenerate the token.